`IMeetingService` is the meeting interface of the Zoom Meeting SDK for Linux, as documented in the Linux reference of the partner-built Zoom plugin in Anthropic's `anthropics/knowledge-work-plugins` repository. Four of its core methods return `SDKError`, and two report on the current meeting:

```
SetEvent(IMeetingServiceEvent*)   -> SDKError       // set meeting callback
Join(JoinParam&)                  -> SDKError       // join meeting
Start(StartParam&)                -> SDKError       // start meeting
Leave(LeaveMeetingCmd)            -> SDKError       // leave meeting
GetMeetingStatus()                -> MeetingStatus
GetMeetingInfo()                  -> IMeetingInfo*
```

The reference notes that methods and types may vary by SDK version, so the SDK headers should be checked.